**Q: New to this. How do I take the widget Claude made off my iPhone's Home Screen, and is it gone for good after that?**

Touch and hold the widget, tap "Remove Widget," then tap "Remove." That clears it from the Home Screen only. The widget isn't deleted, and if Claude set up a scheduled task to supply its content, the task keeps running, with each run counting toward your usage limits.

Deleting is a separate action: open the widget in Artifacts in the Claude app, tap "···," and tap "Delete." These steps cover custom widgets made with Claude for iOS, in beta on the Pro, Max, and Ultra plans.